**Authenticating a nightly eligibility list job**

*Writing a nightly job that pulls the Enterprise Frontier Safeguards (EFS) eligibility list. What should it authenticate with, and for which workspace?*

A scheduled job is a workload, so give it a Workload Identity Federation token with the `workspace:developer` scope. The workspace is flexible: eligibility list calls and user profile calls, together called onboarding calls because they onboard a customer to EFS, work with a credential for any workspace in the organization that carries your customers' traffic. What matters is that the workspace belongs to that organization. When you make the same calls by hand on your own machine, use CLI sign-in as the credential.